**Q: Which Claude models give the deepest discount on cached input tokens?**

Measured against base input price, prompt-cache reads are cheapest on the Fable and Mythos models in the first two rows:

| Models | Read multiplier | Read price |
|---|---|---|
| Claude Fable 5.2, Claude Mythos 5.2 | 0.025× | $0.20/MTok |
| Claude Fable 5.1, Claude Mythos 5.1 | 0.025× | $0.25/MTok |
| Claude Opus 5.6, Claude Opus 5.5 | 0.05× | $0.20/MTok |
| Claude Sonnet 5.6, Claude Sonnet 5.5 | 0.05× | $0.10/MTok |

Other models pay about 0.1×. The deepest discount is not the lowest dollar price: among these eight models, Claude Sonnet 5.6 and Claude Sonnet 5.5 charge the least per million tokens read, despite the larger multiplier.